**From trigger to held drafts: a sequence of events**

The Claude for Manufacturing plugin's `supplier-quote-request` skill prescribes an order of work for steps 8 and 9. The sequence below follows an event triggered by a supplier-caused flag, with three suppliers to ask.

**First, candidates are gathered.** They come from the `### Approved suppliers` table in `## Plant context` (captured at `onboarding`), from ERP vendor records in NetSuite, Infor M3 or the vendor export, and from the current purchase orders, which identify the incumbent for comparison. With this trigger the implicated supplier is the incumbent, and the list notes that the buyer decides whether to invite it back.

**Next, the list is laid out** under Supplier, ID, Approval status, Basis and Requalification. Counts of approved suppliers, not confirmed approved suppliers and single-source commodities go in the figures block, each with its table and filter.

**Then each email draft is tested for holds.** A draft is held if the supplier has no contact address on file, the released package lacks a response due date, the drawing revision is unverified, or the supplier is not confirmed approved for the process with no requalification decision from the buyer. Held drafts get the same outbound check and the header `=== SUPPLIER EMAIL — HELD — <supplier> ===`.

**Finally, the reasons are displayed.** Conditions affecting every draft appear once, above the drafts: *"Held, all three drafts: no contact email on file; no response date in the package."* Above each block sits a short status line, *"Held: the shared conditions above"*, extended where needed, as in *"and Example Plating is not confirmed approved for black oxide"*. That supplier-specific wording never moves into the shared notice, and all three drafts still state that they are held.